During a design review, a security architect objects that an agent's good behavior seems to rest entirely on the model itself. She wants to know what remains if one defense fails.

Anthropic describes agent protection as layered. It starts with safeguards inside the model. Claude Managed Agents, Anthropic's suite of APIs for building and deploying agents, and NVIDIA OpenShell, NVIDIA's open source secure runtime software, add limits that sit outside the model and apply to what the agent does.

Two design points from Anthropic's September 28, 2026 post answer her concern. First, each layer is designed to enforce its limits independently, so protection doesn't depend on any single layer. Second, the layers are modular, so companies can adopt the ones that fit their setup. Her team doesn't have to take every layer and can choose among them.